Workload Identity Federation (WIF) is a way for Claude Code Action to authenticate to the Claude API without a static key. The action takes the OIDC token that GitHub Actions issues to the running workflow and exchanges it for a short-lived Anthropic access token. With WIF configured, the repository has no `ANTHROPIC_API_KEY` secret that anyone needs to create, store or rotate.